A data consultancy has agents building quarterly reports, with drafts and spreadsheets piling up in each session's working folder. The team upgraded from 0.16.x a few days ago and now wants to put the earlier version back on the same database, assuming the work in progress will carry on.

That assumption is unsafe. In self-hosted Claude Managed Agents, running the old release on the migrated database is called a redeploy. When the release you redeploy is 0.16.x or earlier, sessions that the new release served can fail or end once the rollback is done. Those sessions can also lose their `/workspace` files.

A redeploy does keep every database record, but that doesn't protect these sessions or their files. The consultancy should count every report session that ran on the new release as at risk when deciding whether to go back to 0.16.x.